**`read_console` and `read_network` report increments**

`read_console` returns a tab's log, warning and error lines, and `read_network` returns its requests with method, URL, status, MIME type and timing. Each reports only what accumulated since the last read, one line per entry. Both are diagnostic members of the Claude API's browser use tool and are disabled by default; this entry turns them on:

```json
{
  "type": "browser_toolset_20260801",
  "configs": {
    "read_console": { "enabled": true },
    "read_network": { "enabled": true }
  }
}
```

Your application gathers the entries from the browser it runs.